Just under 1 MB of skill text, whether in a single file or spread over several, became acceptable in third-party deployments of Claude Desktop on 2026-12-04. It required Claude Sonnet 5.5 or Claude Opus 5.5 in the model list, with `behavesAs` if the model appeared under a different name. An entry with `supports1m` set to `false` didn't qualify. This was the skill scanning change in v18.35363.2.